**Q: I'm student teaching in second grade and want a story-comprehension lesson. How does the Claude for Teachers lesson-plan skill usually lay one out?**

The `k12-lesson-plan-creation` skill calls this K–2 type Comprehension via Read-Aloud. Its typical arc opens with a 5-minute Phonics Warm-Up. In the Read-Aloud, the teacher reads the anchor text and stops at planned points for oral text-dependent questions. Text-Dependent Discussion follows as oral think-pair-share, moving from general understanding to key details, vocabulary and simple inference, with every student responding. Vocabulary covers 2 Tier 2 words with definition, context and examples. In Shared Writing the class co-constructs a response using the target words. The Exit Ticket is one oral or simple written comprehension question.